To get the text of a scanned PDF as a single string, convert the file to images, run optical character recognition (OCR) on each image, and join the results in order. In the code below, `text` starts empty and grows by the output of `pytesseract.image_to_string(image)` on every pass through the loop.

```python
import pytesseract
from pdf2image import convert_from_path

def extract_text_with_ocr(pdf_path):
    images = convert_from_path(pdf_path)
    text = ""
    for i, image in enumerate(images):
        text += pytesseract.image_to_string(image)
    return text
```

The PDF skill's REFERENCE.md in the research-agent demo of anthropics/claude-agent-sdk-demos provides this routine under the name `extract_text_with_ocr`.